**We have a bunch of separate orgs under one parent account. Is there an API call that shows me all of them?**

Yes. Anthropic's Compliance API has a List organizations endpoint, `GET /v1/compliance/organizations`, which lists the organizations that sit under the parent organization. The full URL is `https://api.anthropic.com/v1/compliance/organizations`. Each entry in the response's `data` array describes one organization, with its name, its UUID, its creation time and, optionally, its type. A single request returns up to 1000 organizations, and the `limit` and `page` query parameters let you move through a longer list.